A travel planning app has two finished background searches, one for flights and one for hotels, plus a new message from the traveler. The developer's code puts the traveler's text first and sorts the search outputs by start time.

These outputs are late results of async tools on the Claude API: `tool_result` blocks sent after a custom tool call was first answered as running. As in every `user` message, they must come before any text, so the traveler's words move to the end. The sorting is unnecessary, because the results can appear in any order among themselves.

```json
{
  "role": "user",
  "content": [
    { "type": "tool_result", "tool_use_id": "toolu_02", "content": "3 hotels found." },
    { "type": "tool_result", "tool_use_id": "toolu_01", "content": "5 flights found." }
  ]
}
```

The traveler's text goes after both blocks. On Claude Haiku 5.5, send it separately, after Claude's response to the results.